**Code review: the Python `Retriever` class**

This review covers the `Retriever` from the multi-index RAG pipeline in the Claude Academy course Building with the Claude API. The class wraps several search indexes behind one interface.

```python
class Retriever:
    def __init__(self, *indexes: SearchIndex):
        if len(indexes) == 0:
            raise ValueError("At least one index must be provided")
        self._indexes = list(indexes)

    def add_document(self, document: Dict[str, Any]):
        for index in self._indexes:
            index.add_document(document)

    def search(self, query_text: str, k: int = 1, k_rrf: int = 60):
        # Get results from all indexes
        # Track document ranks across indexes
        # Apply RRF scoring formula
        # Return merged and sorted results
        ...
```

**Constructor.** Because of `*indexes`, a caller may pass any number of indexes, and they are kept as a list in `self._indexes`. Passing none raises a `ValueError` with the message "At least one index must be provided".

**Adding documents.** One call to `add_document` loops over the list and hands the same document to every wrapped index.

**Searching.** The signature takes `query_text`, then `k` defaulting to 1 and `k_rrf` defaulting to 60. The body above is an outline of four steps that still has to be filled in: collect results from all indexes, record each document's rank in each of them, score with reciprocal rank fusion (RRF, a formula that merges rankings), and return the merged list in sorted order.

**Coupling.** The class never names a concrete index type. The course's `VectorIndex` (semantic search with embeddings) and `BM25Index` (lexical search) have nearly identical APIs, each offering `add_document()` and `search()`, and that consistency lets a single wrapper drive both without being tightly coupled to either.